While adding Claude to a data team's Slack channel, Farah pastes a mistyped identifier for the place where Claude's sessions should run and gets a "not found" response. She needs to know whether her request left a half-configured channel behind.

On the beta Claude Tag endpoint Set Up Slack Channel (`POST /v1/organizations/claude_tag/slack_channels`), the value at `error.details.error_code` tells her. When `settings.environment_id` names no Environment within the organization's reach, the status is HTTP 404 with `environment_not_found`. If the request had already set the channel up by then, the 404 code is `slack_channel_set_up_environment_not_found`, and the channel stays set up with every setting unset.

Farah corrects `environment_id` and sends the request again, which is safe to repeat. The field takes an active environment of the organization, starting with `env_`, or a self-hosted runner pool that every member may use, starting with `ccpool_`.